Moving a Claude Opus 4.8 workload from the Claude API to Microsoft Foundry or to Claude Platform on AWS requires no change to the model identifier. The same holds for Claude Models on Google Cloud, in both the Google managed and the Anthropic managed offering. Each of these five platforms names the model with one unprefixed ID:

```
claude-opus-4-8
```